Tomás is writing a small helper function for a research lab's tooling. The function should remove one finished bulk job from the Claude API, and he is unsure how to tell the API which job he means: in a query string, in a JSON body, or somewhere else.

The Claude API's Delete a Message Batch endpoint identifies the batch through the URL path. It takes one path parameter, `message_batch_id`, a string that holds the ID of the Message Batch to delete. The pattern is `DELETE /v1/messages/batches/{message_batch_id}`. For a batch with the ID `msgbatch_013Zva2CMHLNnXjNJJKqJ2EF`, the request becomes:

```
DELETE /v1/messages/batches/msgbatch_013Zva2CMHLNnXjNJJKqJ2EF
```

His helper takes that ID as a string argument and places it at the end of the path. The batch must have finished processing; an in-progress batch needs to be canceled before it can be deleted.